**My team wants to try a new AI practice next quarter. If I describe it to policy-monitor in claude-for-legal, what gets checked and what comes back?**

Describing the practice puts the policy-monitor skill, from Anthropic's ai-governance-legal plugin, into direct query mode. The skill tells Claude to parse the proposed practice and diff it against the current AI policy on six points: use case coverage, automation level, affected parties, disclosure, vendor data use and oversight. The output states what is covered, what is missing and what conflicts. It also includes suggested language for each gap, an entry for the use case registry if one is needed, and a timing recommendation. A call looks like this:

```
/ai-governance-legal:policy-monitor "We want to use AI to automatically flag expense reports for review"
```